A security reviewer must sign off before agents run code in her company's Kubernetes cluster. She wants evidence that session pods use an isolating runtime and a locked-down namespace, and so far she has only a colleague's checklist.

The preflight checks of `cma-dispatcher`, the process that provisions a sandbox pod per CMA session, test three such settings on both the claim path and the direct path:

- The SandboxTemplate's `runtimeClassName` resolves to a RuntimeClass whose handler is `runsc` or `gvisor` (both gVisor) or a Kata handler.
- The SandboxTemplate carries `networkPolicyManagement: Unmanaged`. The check reads the template as the cluster stores it, so a value that appears only in a local manifest does not count.
- The namespace carries `pod-security.kubernetes.io/enforce: restricted`.

A RuntimeClass with any other handler does not meet the first requirement.